A report generator that spends most of its time waiting for Claude Opus 5.5 to finish long answers is limited by output tokens per second (OTPS), the rate at which the model emits text. Claude Platform can raise that rate by as much as 2.5x relative to standard speed, in exchange for a premium price. The gain does not extend to time to first token (TTFT), the delay before the first piece of the answer arrives. The feature offering this is called fast mode, and in the Messages API it is requested with `speed: "fast"`.